Learning from individual transcripts and cleaning up the resulting memory are treated as two separate jobs in one Claude Managed Agents example from Anthropic. Reading falls to an analyzer agent, whose scope is one transcript and whose output is what it learned, added to memory. Tidying falls to an organizer agent, whose scope is the entire memory and whose turn comes after the analyzers have finished. Both agents are predefined, and the prompt refers to them through the placeholders `{analyzer_name}` and `{organizer_name}`. This division appears in the memory_distill `work_request.md` prompt of the claude-cookbooks repository.